**One app instance, several engagements in Zoom Contact Center**

More than one engagement context can reach the same running instance of a Zoom Contact Center app. Chat, SMS and email workflows in particular should not be built on the assumption that just one engagement is active. The recommended way to keep drafts and workflow state separate is to store them per engagement, using `engagementId`. That guidance appears in the Contact Center 5-Minute Preflight Runbook of the partner-built Zoom plugin in Anthropic's knowledge-work-plugins repository.